**Q: I'm new to running several Claude Code sessions at once, and they can apparently message each other. Can I control whether a session takes in messages from my other ones?**

Yes, open `/config` and look for the row called "Messages from your other sessions". Claude Code 2.1.232 (August 13, 2026) added it. The row governs inbound cross-session messages, meaning messages that arrive from another of your sessions, and it sets whether they are accepted, held or refused.

A second `/config` row, "Dialog expiry", arrived in that same release. If neither row shows up for you, run `claude --version` to see whether your installation is older than 2.1.232.